`cleanupPeriodDays` is the Claude Code setting that fixes the age after which the retention sweep deletes session files under `~/.claude/`. When the value comes from managed settings, Claude Code runs the sweep at that managed value even if a lower-priority settings file contains errors. Managed settings rank above files such as `.claude/settings.local.json`, `.claude/settings.json` and `~/.claude/settings.json`, and a mistake in one of those files doesn't pause the sweep in this case.